**Q: If a generated answer is sensible and mostly on topic, why would the judge in the Claude Cookbook RAG eval still fail it?**

Because it left out a critical element of the reference answer. In the recorded end-to-end evaluation of the July 2024 Claude Cookbook "Retrieval augmented generation" guide, the judge, Claude 3.5 Sonnet, marked such answers incorrect even when the rest was reasonable. One answer about chain of thought prompting covered latency but skipped the other of two key decision factors, whether the task needs in-depth thinking. Another, about evaluating a ticket classification system, discussed cost and speed in general terms without naming 95th percentile response time and average cost per classification. The judge allowed that its other suggested metrics might be useful, and still returned `<is_correct>false</is_correct>`.